**Labeling a Claude Code session for usage reports**

On Enterprise plans, and subject to the organization's data and compliance setup, a Claude Code user can attach as many as five admin-defined tags to a session's usage reports. This works only outside cloud sessions, on v2.1.345 or later, with a claude.ai sign-in and feature-flag fetching, and when a tag with predefined values is marked **Optional** or **Required** for **Chats and sessions**. The command is `/tags`, which accepts `tag=value` pairs or `clear`, and presents a list to choose from when given no arguments.

```
/tags
/tags clear
```